**The redirect file behind `--web`**

In its latest version, `ant` launches the viewer of `ant beta:sessions connect --web` indirectly: it opens a file in the system's temporary directory, and that file redirects the browser to the viewer's URL. A browser without access to the directory shows "File not found", `ERR_FILE_NOT_FOUND` or a similar error rather than the Claude Managed Agents session. The URL can be opened only once, but this failure does not use it up, so pasting it within 2 minutes of printing still works.